A student building a bookshop chatbot for a course project asks his mentor which parts of a request can be reused from one call to the next, and in what order they count.

The commerce-prompt-caching skill, part of the commerce-builder plugin in Anthropic's commerce-agents repository, gives the layout. A request's cacheable prefix runs `tools` first, then `system`, then the messages. A cache breakpoint is a mark that ends a span, and the next call reads that span back from cache.

The reference shopping and merchant agents follow this order with one breakpoint per part: on the last tool, on the static system text, and on the newest persisted message. The skill warns that per-request bytes in the tool list or the static system text would break that span on every request, so those agents keep such material out of both.